Before her team adds a new app-building connector to Claude, an engineering lead at a logistics firm wants a written inventory of every operation it offers, with exact names, so she can note them in the team wiki.

The connector is v0 MCP, Vercel's official MCP server for v0, its AI app builder. Its Claude marketplace listing names eight tools:

```
createChat
getChat
getPreview
import-claude-design-from-url
listChats
listMessages
resolveTask
sendChatMessage
```

Four of the names refer to chats: `createChat`, `getChat`, `listChats` and `sendChatMessage`. The other four are `listMessages`, `getPreview`, `resolveTask` and `import-claude-design-from-url`. When copying them, she should keep the spelling as shown, since `import-claude-design-from-url` is written in lowercase with hyphens while the remaining seven run their words together with capitals. The listing describes the server as a way to import designs, manage chats, send prompts and get live previews of generated apps.